Two sisters own separate businesses. Hana's dental lab pays staff through a payroll service, while June works out the pay at her flower shop by hand. Both ask Claude to record last week's pay in their books, and both wonder which numbers will go in.

The payroll-prep skill in Anthropic's small-business plugin answers this in its Books Sync reference. For the payroll journal entry, Claude is told to pull the final figures from the payroll provider where possible, which is Hana's case. Where the owner ran payroll manually, as June did, Claude is told to ask her to confirm the final gross and tax amounts before posting.

Final figures matter because a proposed run and the actual run differ whenever the owner edited a line at the last step, and an entry built from the proposal will not reconcile to the bank.